In the design document for a satellite-telemetry anomaly explainer, the model line still says "mythos preview". The team is now turning that document into production code on the Claude API and wonders which ID to enter.

Claude Mythos Preview, `claude-mythos-preview`, is deprecated, and its retirement date has yet to be announced. That status applies to the Claude API, Claude Platform on AWS, Claude Models on Google Cloud (Anthropic managed) and Microsoft Foundry; Amazon Bedrock and Claude Models on Google Cloud (Google managed) set their own schedules.

Its successor is Claude Mythos 5.2, so a request for "mythos preview" maps to `claude-mythos-5-2`. One condition has to be checked first: Claude Mythos 5.2 is limited to verified organizations. If the telemetry team's organization is verified, it enters `claude-mythos-5-2`. If it is not, it enters `claude-fable-5-2`, the ID of Claude Fable 5.2.